**Most PDFs my Agent Skill handles are plain text, but a few are scans. One library or several?**

Name one default library, then add an escape hatch, which is a single stated alternative for the special case. For this Python setup the instruction could read:

````markdown
Use pdfplumber for text extraction:
```python
import pdfplumber
```

For scanned PDFs requiring OCR, use pdf2image with pytesseract instead.
````

Here pdfplumber covers ordinary text extraction, and pdf2image with pytesseract is reserved for scans that need OCR. The version to avoid is an open-ended list offering pypdf, or pdfplumber, or PyMuPDF, or pdf2image and so on, which is confusing. A Skill should present multiple approaches only when doing so is necessary.